A firmware developer first asks an agent for a draft analysis of his parser, then pastes the whole file again with follow-up information. In the Python Claude Agent SDK, a `ClaudeSDKClient` session keeps both turns together, so the second turn sees the first turn's tool results without the code being re-sent. The Claude Cookbook vulnerability detection agent (April 22, 2026, `claude-opus-4-7`) does it this way:

```python
async with ClaudeSDKClient(options=tm_options) as tm_agent:
    await tm_agent.query(BOOTSTRAP_PROMPT)
    draft_tm = await collect(tm_agent.receive_response())
    await tm_agent.query(INTERVIEW_PROMPT)
    await collect(tm_agent.receive_response())
```

Here `tm_options` is a `ClaudeAgentOptions` object, `BOOTSTRAP_PROMPT` requests a draft threat model, and `INTERVIEW_PROMPT` supplies the owner's answers. `collect` is the recipe's own helper, which loops over the message stream to its end and returns the text. Both `query()` calls go to the same client, each followed by a full read of `receive_response()`.